Support tickets reach Rahul with nothing more than "sign-in failed, code 4" or "code 5" from a Windows training app that embeds Zoom. He wants a cheat sheet for the low numbers.

The Zoom plugin's troubleshooting guide for the Zoom Windows Meeting SDK v6.7.2.26830 lists these login error codes:

- 0 `LoginFail_None`: initial status
- 1 `LoginFail_EmailLoginDisable`: email login is disabled
- 2 `LoginFail_UserNotExist`: the user does not exist
- 3 `LoginFail_WrongPassword`: incorrect password
- 4 `LoginFail_AccountLocked`: the account is locked
- 5 `LoginFail_SDKNeedUpdate`: the SDK version is unsupported
- 6 `LoginFail_TooManyFailedAttempts`: too many failed attempts

A code 4 ticket therefore concerns a locked account, while code 5 points at the SDK version in the app and not at the user's credentials. Code 0 is only the starting status.